**Small project rules with no exceptions**

Mei works on a service whose API client is produced by a generator. Hand edits to that folder vanish at the next build, so she added a line to `CLAUDE.md`, the instruction file Claude reads: "Never edit the generated client in `src/gen/`."

Claude Code would follow that line nearly every time, but whether it does on a given turn stays Claude's call. Deterministic controls, which the user configures and Claude Code applies instead of the model, exist for rules that shouldn't be left to Claude's judgment. Such rules needn't be dramatic. They are usually specific to one project and can be very niche, like "always run the license-header script after creating a file."

Mei should move her rule into a deterministic control, such as a deny rule or a hook.